# Decision guide: which language can host the MCP-wrapping worker?

To expose a private MCP server through Claude Managed Agents (beta), a worker in your self-hosted sandbox acts as the MCP client and serves the server's tools as custom tools. Two questions settle the language and the packages.

**1. Will this code run the SDK's worker?** `EnvironmentWorker` ships only in the Python, TypeScript and Go SDKs, so choose one of those. The Anthropic SDK's client-side MCP helpers convert the server's tools into runnable tools, which you register next to the built-in toolset. The helpers need an MCP SDK installed alongside the Anthropic SDK.

| Language | Helper | Built-in toolset |
| --- | --- | --- |
| Python | `async_mcp_tool()` from `anthropic.lib.tools.mcp` | `beta_agent_toolset_20260401()` |
| TypeScript | `mcpTools()` | `betaAgentToolset20260401()` |
| Go | `mcp.NewBetaTools()` | `agenttoolset.BetaAgentToolset20260401()` |

**2. Does the MCP server require credentials?** If so, configure them on the option that you hand to the MCP transport.

| Language | MCP SDK | Credential option |
| --- | --- | --- |
| Python | `pip install "anthropic[mcp]" "mcp>=1.24"` | `http_client` |
| TypeScript | `npm install @modelcontextprotocol/sdk` | `requestInit` |
| Go | `go get github.com/modelcontextprotocol/go-sdk` | `HTTPClient` |
| C# | `dotnet add package ModelContextProtocol` | `AdditionalHeaders` |
| Java | `com.anthropic:anthropic-java-mcp` | `.customizeRequest()` |
| PHP | `composer require mcp/sdk` | `headers` |
| Ruby | `bundle add mcp faraday event_stream_parser` | `headers` |
| Rust | `cargo add rmcp --features client,transport-streamable-http-client-reqwest` | `.custom_headers()` |

The last five languages have an MCP SDK and a credential option, but none of them includes `EnvironmentWorker`.